# Troubleshooting Claude Tag: "Claude can't work with you in this conversation"

**Symptom.** Someone mentions Claude in a Slack channel shared across workspaces in an Enterprise Grid and gets a notice visible only to them. It opens with "Claude can't work with you in this conversation" and says Claude couldn't confirm that their Slack workspace belongs to the Claude organization the conversation uses.

**Background.** In these channels, Claude Tag looks at the sender's workspace memberships before it acts on a request. A *paired* workspace is one linked to a Claude organization. A person's *home workspace* is the one Slack lists as the workspace on their account.

**Possible causes.**

1. The sender's home workspace is paired to a different Claude organization.
2. The sender isn't in any of your paired workspaces, and some workspace in the Grid is paired to another Claude organization.
3. The sender isn't in any of your paired workspaces, and Slack reports no home workspace for them.

**Fix.** First find out whether a second Claude organization is paired anywhere in the Grid.

| Another Claude organization paired in the Grid? | What to do |
| :- | :- |
| No | Add the sender to a workspace paired to your organization, or pair their workspace to your organization. |
| Yes | Add the sender to a workspace paired to your organization, and use a channel that belongs to that workspace alone. |

**A similar notice.** "Claude couldn't check your Slack workspace right now" means the check didn't finish. Have the sender try again. If the notice repeats and the Claude app isn't installed for the entire Slack organization, a Slack Org Owner or Org Admin should install it across the Grid.

**Confirming the fix.** The sender's next mention of Claude arrives without the notice.